# Worked Example: Daily Errors Around a Deploy

A user asks Claude to chart daily error counts and show whether a deploy changed them. The graphing skill in the claude-tag-data-viz plugin, which supplies a helper kit called chartkit, guides the decisions below.

**Missing days.** The data has no rows for several dates. The skill warns that a timeseries with missing days misleads on a continuous axis, and `zero_fill_days(pairs)` fills those days with zero. The gaps here are days on which no errors occurred, so the fill is correct. Had the gaps come from sparse sampling, zeros would be the lie and the helper would be skipped.

**Smoothing.** A trend line comes from `rolling_mean(values, w)`, which is a trailing average. Its early points average what exists so far. The data ends today, and the skill says not to center a rolling average on such data.

**Legend.** Daily counts plus the rolling mean make two series, so a legend is warranted. With the counts alone, the title would name the series and the legend would be left off.

**Annotation.** The deploy is what the user asked about, so it gets a line on the chart. A threshold, the peak or an anomaly the user raised would also qualify. The skill counts an annotation the reader did not need as clutter.

**Frame.** `finish` adds three pieces of text: a title stating what the chart shows, a subtitle with the time range or scope, and a caption saying where the data came from and when.

```python
ck.finish(ax, title="What the chart shows", subtitle="scope or time range",
          source="source: where the data came from, date")
```

Any of the three may be skipped, but only deliberately.